**Q: My QuickDesign promo is just one person talking to camera over several segments. I assume one reference image is enough?**

Yes. The QuickDesign skill calls this a pure talking-head segment: the on-screen model talks or voices over, with no major prop or pose change from the previous segment. Its instruction is to generate no new image and reuse the source reference image, meaning the original picture the video is based on. A single reference works for the whole video, so the cost is 0 image edits. The skill describes this as the typical case and gives the example of a UGC (user-generated content) promo where the model simply speaks across segments.